Settings can vanish silently on a Kubernetes deployment of self-hosted Claude Managed Agents. If you append a new `server` block to hold your SMTP details, Helm discards the first block with that name, uses the last, and prints no error. To add email without losing anything, edit the `server` block that exists and place the email settings under its `config` key.